**Briefing for Security Reviewers: Claude Enterprise Controls**

**Scope.** This briefing summarizes the security, compliance and admin controls that Anthropic lists on its Claude enterprise solutions page.

**Training on customer data.** Anthropic states that inputs and outputs are not used to train its models by default. Its data practices can be reviewed at the Trust Center.

**Listed controls**, grouped here by purpose:

- *Identity and access:* single sign-on (SSO/SAML) and domain capture, directory sync (SCIM), and role-based access control.
- *Compliance:* SOC 2, ISO 27001, GDPR and CCPA compliance, a HIPAA-ready offering, and a Compliance API.
- *Monitoring and cost:* usage analytics and reporting, spend controls, and audit logs and OpenTelemetry monitoring.
- *Data:* data retention controls.

**Availability limit.** Data retention controls and audit logs are currently available on Claude Enterprise only. Claude Enterprise is the plan that deploys Claude to a company's workforce. It bundles Enterprise security and compliance, SSO, SCIM directory sync and audit logs with chat, Claude Code, Cowork and connectors, among other features.

**A regulated customer's view.** A large European life sciences company that uses Claude Code said, "In a highly regulated industry, we can't just throw our data and information into a large language model and hope for the best." It credited conversations with Anthropic for guiding how it could securely use Claude for planning, strategic tasks and code generation. Anthropic reported that the company's clinical study documentation went from 10 weeks to 10 minutes, a result that it labelled 1000x.